**Bash timeout variables and the end of the MCP wizard**

On May 13, 2025, Claude Code deprecated its interactive wizard for setting up MCP (Model Context Protocol) servers and favored other MCP commands in its place. The update also gave users a pair of environment variables for bash timeouts, one for the default and one for the maximum. They were named `BASH_DEFAULT_TIMEOUT_MS` and `BASH_MAX_TIMEOUT_MS`, and the version was 0.2.108.